**Declaring SPIRE entries instead of running a command**

Every SPIRE workload that federates with the Claude API must be registered so that its selectors map to a SPIFFE ID. Running `spire-server entry create` directly is one way to do that. A team that prefers to declare its entries as Kubernetes resources has another route, provided the cluster runs spire-controller-manager: the `ClusterSPIFFEID` custom resource.